The board of a multinational retailer already works with several large consulting firms. Before approving a Claude rollout, a director asks the head of strategy whether any of those familiar names are listed as partners for that kind of work.

She can check the Service partners page of the Claude marketplace, which lists firms that organizations can bring in to roll Claude out. The page groups firms into Global Premier, Preferred and Select tiers. Under the Global Premier heading it shows these six, among the 420 partners in the full directory:

- Accenture
- Bain & Company
- Boston Consulting Group
- Capgemini
- Cognizant
- Deloitte

Each of the six has a description of its services and the label "Global Premier". She can set these names beside the retailer's current advisers and report any overlap to the board.